**Keeping add-in search queries on your own infrastructure**

Search queries from Claude's Office add-ins (Claude for M365) can be kept on systems that the organization controls. The setup has two parts. First, the organization makes its own search tool available from a server inside its network and attaches it to the add-in. Second, the admin disables the built-in search, so the model uses the attached tool. The tool is attached through the `mcp_servers` key, and the built-in search is turned off by putting `web_search` in `disabled_features`.